A software team lead is wary of personality advice. She has heard colleagues reduced to labels before, and when a coworker suggests asking an AI assistant how to approach a quiet engineer, she asks what the advice would be based on.

For the Cloverleaf plugin for Claude, the stated answer comes from Cloverleaf. Among the key features in its Claude marketplace listing, Cloverleaf claims that the guidance is "grounded in validated assessment data, not stereotypes." The data comes from personality and strengths assessments that the team has already taken, including DISC, 16 Types, Enneagram and Motivating Values. According to the listing, Claude pulls a colleague's assessment-based insights and responds with specific, behavior-based guidance. The lead can connect her Cloverleaf account, ask about the engineer, and compare the answer with that claim.